Two requests keep arriving at a film festival's programming assistant. One says "check these nine submissions' screening histories, then summarize." The other asks for a profile of a single director whose interviews and reviews run very long. The assistant handles both in one long sequential loop, and its developer wonders whether either deserves a different design.

Both do. Claude Managed Agents (beta) offers multiagent sessions, where a coordinator agent delegates to subagents, and two signs point to using one. The first is work that divides into independent pieces: several sources to research, many files or records to process, or anything shaped like "look into N things, then summarize." The nine submissions match that. The second is a single piece whose reading would fill the agent's context, as the director profile does. Each delegated piece gets a fresh context window, and only its report returns to the coordinator.